**Worried that resending the history will refill the context**

The engineer behind a genealogy research agent notices that her requests still carry hundreds of old messages after summarization. She kept them because an archive lookup, made through async tools, was unfinished when the `compaction` block was written. She wonders whether all that text is counted again.

With threshold compaction on the Claude API (beta, `compact-2026-01-12`), it isn't, provided the block has a summary. Keeping the messages before the block is required when an async call's latest `tool_result` has `status: "running"`. Claude still receives that call and its latest result, and among the kept messages only those two items count toward input tokens.

The condition matters: this reduced count applies only when the block has a summary, that is, when its `content` is not `null`. Removing the messages to save tokens would cause the `unexpected tool_use_id` error when later results arrive.